Her company keeps files on an internal download server, so an IT administrator guessed at a type name for it when she listed a new Claude Code plugin for the support staff. The name seemed sensible to her, but the check came back with an error before anyone could install the plugin.

In a Claude Code plugin marketplace, each entry in `.claude-plugin/marketplace.json` has a plugin `source` telling Claude Code where to fetch the plugin. Only the supported plugin source types are accepted, among them `github`, `npm`, `archive` and relative paths. An entry whose type isn't one of the supported ones matches nothing, and `claude plugin validate` fails with `plugins.i.source: Invalid input`. She needs to replace the guessed type with a supported one, fill in that type's required fields, and run `claude plugin validate <path>` again. Writing `unsupported` as the type is also an error, since it's a parse-time placeholder.